When Claude sends several computer use actions in a single turn (a batch), the end of the batch is where a prompt caching breakpoint lands, whichever `tool_use` or `tool_result` block in that batch carries it. A breakpoint at the tool definition is declared elsewhere: in the `tools` array, through the optional `cache_control` parameter, for example `"cache_control": {"type": "ephemeral"}`. For the toolset definition, that parameter belongs solely on the `computer_toolset_20260801` entry itself.